In C#, running your own Model Context Protocol (MCP) connection for use with the Claude API involves two pieces from two packages. The MCP client is supplied by the official `ModelContextProtocol` package. Converting MCP tools, messages and resources to Claude API types is the job of the client-side MCP helpers, shipped separately as `Anthropic.Mcp`. These commands install the pair:

```bash
dotnet add package Anthropic.Mcp
dotnet add package ModelContextProtocol
```